**Q: First time doing computer use! With Claude Opus 5.5, do I need a beta header, and where do the screen dimensions go?**

You need neither. For Claude Opus 5.5 on the Claude API, the computer-use tool is a `tools` entry with only a type. It takes no beta header, no `name` and no display size:

```json
{
  "model": "claude-opus-5-5",
  "tools": [{"type": "computer_toolset_20260801"}]
}
```

Avoid the `computer_20251124` type, which is a 400 for Claude Opus 5.5 on the Claude API. Should you later try Claude Haiku 5.5, send `computer_toolset_20260801` there too. On the Claude API and Google Cloud, Claude Haiku 5.5 returns a 400 for a `computer_20250124` entry.